In a code review for a vineyard's harvest-planning tool, a pull request builds revision URLs from the revision value alone, as if revisions of the agent's uploaded instructions had their own top-level address.

The reviewer points out how Claude Platform's Skills API is laid out. The instructions are a custom skill for a Claude Managed Agents agent, revisions are versions, and every version operation is reached through the parent skill. All four paths begin with `/v1/skills/{id}/versions`:

```
POST   /v1/skills/{id}/versions              Create Version
GET    /v1/skills/{id}/versions              List Versions
GET    /v1/skills/{id}/versions/{version}    Get Version
DELETE /v1/skills/{id}/versions/{version}    Delete Version
```

The fix is to pass the skill ID, for example `skill_abc123`, into each function that touches a version and to build the URL from that shared prefix. Wherever the tool stores a version value, it also stores the ID of the skill that owns it.